`spend.metered` is the event that a Claude apps gateway writes to its audit log for each request that counts toward spend.

```json
{"ts":"2026-11-12T12:42:56.799Z","evt":"spend.metered","request_id":"d4be8cb3-143f-430c-9898-bbe6c7129127","sub":"robin-0001","billing_group":"payments","model":"claude-opus-4-7","input_tokens":100000,"output_tokens":20000,"cache_read_input_tokens":0,"cache_creation_input_tokens":0,"cents":100}
```

The `cents` field is the gateway's estimate of the cost in US cents, and summing it for each `billing_group` value gives a total per group. The gateway doesn't store these events, so keep them in your own log pipeline. Logging by group needs Claude Code v2.1.327 or later on gateway replicas and developers' machines.